**Functions that Claude calls on its own decision**

Some functions on a Model Context Protocol (MCP) server run because Claude judged that it needed them, and their output goes to Claude so that it can complete a task. Neither the application's code nor the user determines when the call happens. The MCP primitive that behaves this way is the tool, which is described as model-controlled because the AI model is the party in charge of calling it.